**Q: Our software intake form has a dropdown with only "MSI" and "EXE", plus a box for silent install switches. What do I put for Claude Desktop?**

Neither option describes it, because the Claude Desktop package for Windows is MSIX rather than MSI or EXE. Since your process names those two formats specifically, confirm with its owners that it accepts MSIX before you plan the Claude for Government rollout. As for the switches box, there is nothing to enter: an MSIX package takes no vendor-specific switches, and it installs without prompts when your management system deploys it.